**Q: A rule-creation event shows a `workspace_id`, so I've been reporting that rule as limited to that one workspace. A colleague says I could be wrong. Who's right?**

Your colleague. In the `platform_federation_rule_created` activity returned by the Claude API's `GET /v1/compliance/activities`, `workspace_id` is the tagged ID of the workspace that the OIDC federation rule references, if one was set. It can be set at the same time as `applies_to_all_workspaces`, the boolean that says whether the rule applies to all of the organization's workspaces.

When both are set, `applies_to_all_workspaces` takes precedence, and the rule covers every workspace in the organization regardless of the workspace named. Check that boolean before drawing any conclusion about the rule's reach from `workspace_id`.